**Recent reasoning can outlive the messages it followed**

An agent on `claude-sonnet-5-6` has its first twenty messages condensed and keeps its last few turns, thinking blocks included. Those blocks were produced after messages that are no longer sent, yet they can still be valid. The reason is authorship: a summary written by the Claude API through compaction (beta header `compact-2026-09-04`) is accepted as a stand-in for the older messages. The mechanism that grants this allowance, on models with preserved thinking, is the prefix check, which matches past thinking against its originating conversation.